In the `/pre-meeting` skill of Anthropic's Claude for Financial Advisors plugin, the prep document's Relationship Signals are filled from whichever input is available: the meeting-intelligence tool (for example Zocks) or the CRM's notes. Claude is told not to wait on both, and never to block because the CRM task list is empty or unmaintained. If both inputs are unavailable, Relationship Signals is not omitted. It is marked "— pending [meeting-intelligence tool / CRM notes]" under the skill's Connector Placeholder Convention.